A `redacted_thinking` block is what Claude returns in place of raw thinking text when internal safety systems flag its thinking process. It can appear when extended thinking, Claude's feature for reasoning before it responds, is enabled. The block's `data` field contains the actual thinking text in encrypted form. The Claude Academy course "Claude with Google Cloud's Vertex AI" shows such a block followed by a `text` block in the assistant message.